**Forty plugins changed preference and one event was recorded**

Imagine an organization-owned marketplace with forty plugins, none of which has its own organization-wide installation setting. An administrator changes the marketplace default through the Plugins API for Claude Enterprise, and all forty report the new value. Looking for forty per-plugin events finds nothing, and comparing `updated_at` timestamps on the plugins finds nothing too, because none of them moved. The record to look for is a single event at the marketplace level, named `marketplace_updated`.